**Streaming a subagent's text to the application**

An application that wants to show what a subagent is writing needs the subagent's text deltas, the incremental fragments of its output, delivered to its own code. Release 0.2.119 of the Claude Agent SDK for TypeScript provided a way to stream those deltas to SDK consumers, through an option named `forwardSubagentText`.